**`Date.now()`, `Math.random()`, and `new Date()` in workflow scripts**

`Date.now()`, `Math.random()`, and `new Date()` with no argument all throw inside a Claude Code dynamic workflow script, the JavaScript that orchestrates subagents:

```javascript
Date.now()     // throws
Math.random()  // throws
new Date()     // throws
```

Claude Code blocks them so that a relaunched run repeats the same `agent()` calls, each of which spawns one subagent. When a script needs a timestamp, pass it in through `args`, the global that carries input given to the workflow at invocation.